# How to run code at session start and end with the Python Claude Agent SDK

In the Claude Agent SDK, a callback hook is a function in your application that the SDK calls on an agent event. The TypeScript SDK accepts callbacks for `SessionStart` and `SessionEnd`. The Python SDK does not, because its `HookEvent` type omits both events. Python applications have two routes.

**Route 1: shell command hooks, for either event**

1. Define the `SessionStart` or `SessionEnd` hook as a shell command hook in a settings file such as `.claude/settings.json`. This is the only form in which the two events are available in Python.
2. Check whether your application sets `setting_sources`, the option that determines which settings files get loaded.
3. If it does, include the source that holds the hooks. The `"project"` source loads `.claude/settings.json` with its hooks:

```python
options = ClaudeAgentOptions(
    setting_sources=["project"],  # Loads .claude/settings.json including hooks
)
```

TypeScript calls the same option `settingSources`, written as `settingSources: ["project" as const]`.

**Route 2: the first response message, for initialization**

When startup logic should run as Python code in your application rather than as a shell command, treat the first message from `client.receive_response()` as the trigger. Here `initialize()` stands for your own function:

```python
async with ClaudeSDKClient(options=options) as client:
    await client.query("Analyze this codebase")
    started = False
    async for message in client.receive_response():
        if not started:
            started = True
            initialize()
        print(message)
```